# Troubleshooting the Claude SDK computer toolset

These entries concern drivers, which are subclasses of `BetaAbstractComputerToolset20260801`, the beta class for the computer use tool in the Claude Python and TypeScript SDKs.

## The constructor raises a configuration error

Check whether the class implements `type`, `key`, or `hold_key`. Any of them requires a `confirm` callable, which approves or refuses each call before it runs. Pass one, or switch those tools off with `configs`.

## The error appears though none of those methods exists

Look for an `execute` override. A class that overrides `execute` counts as implementing all three tools, so the same rule and the same two remedies apply.

## You need types for an `execute` override in TypeScript

Type `name` as `BetaComputerMemberName` and `input` as `BetaComputerMemberInput`:

```typescript
import type {
  BetaComputerMemberInput,
  BetaComputerMemberName
} from "@anthropic-ai/sdk/resources/beta";
```

## Several calls in a turn never reached the desktop

An earlier computer call in that turn failed. The SDK's tool runner then answers each later computer call with `Not executed: an earlier computer action in this turn failed.` Look for the first failure. If you run your own loop, return that exact sentence for the calls you skip. The text used for browser calls is different, so don't reuse it.

## Local paths show up in the conversation

The SDK leaves local paths visible in a computer tool's error text and in the text the tool returns. Both are passed to Claude, cut at 4,096 characters. Catch exceptions inside each tool and raise `ToolError` (throw it in TypeScript) with wording you chose.